A distributed systems engineer has limited time for testing and cannot examine every component with equal care. Where should the effort go? Datadog faced that question with Courier, a distributed queuing system it introduced in 2024. Courier took one year to build, completely by hand and from scratch.

Sesh Nalla, Datadog's VP of engineering, recalled the lesson in a July 21, 2026 claude.com article: "The difficulty was not building the parts; it was making the interactions between them observable, testable, and verifiable." The team was therefore rigorous with formal modeling and simulation. It identified the parts where mistakes would be expensive or hard to reverse and raised the rigor there. Courier was the first of three projects on the path to Temper, Datadog's kernel for verifying specifications that agents write.